**I'm new to Zoom Rivet and I'm about to fill in my environment variables. What does the `TeamChatClient` constructor get handed in the Zoom plugin's starter example, and where do the secrets come from?**

Five options go in: `clientId`, `clientSecret`, `webhooksSecretToken`, `installerOptions` and `port`. In the getting-started pattern of the Zoom plugin (part of Anthropic's knowledge-work-plugins repository), the first three are read from environment variables named `RIVET_CLIENT_ID`, `RIVET_CLIENT_SECRET` and `RIVET_WEBHOOK_SECRET_TOKEN`:

```javascript
const teamchatClient = new TeamChatClient({
  clientId: process.env.RIVET_CLIENT_ID,
  clientSecret: process.env.RIVET_CLIENT_SECRET,
  webhooksSecretToken: process.env.RIVET_WEBHOOK_SECRET_TOKEN,
  installerOptions: {
    redirectUri: process.env.RIVET_REDIRECT_URI,
    stateStore: process.env.RIVET_STATE_STORE_SECRET,
  },
  port: Number(process.env.RIVET_PORT || 8080),
});
```

Watch the spelling: the option is `webhooksSecretToken`, plural, while the variable is `RIVET_WEBHOOK_SECRET_TOKEN`, singular.